**Would a different HTTP library fix my stuck poller?**

*Our homemade Python poller for Claude Managed Agents events uses `requests` with `timeout=(5, 60)` and occasionally freezes without raising. I'm about to port it to `httpx.Timeout(120)`. Will that cure it?*

The port won't help, because both settings share the weakness. They are per-chunk read timeouts, and they reset on every byte received. A response that trickles in keeps restarting the clock, so the timeout never fires and the call can block forever. Neither value limits the total duration of a call.

The preferred route is the Anthropic SDK's `client.beta.sessions.events.list(session_id=session.id)`. If you need a hard wall-clock deadline, track `time.monotonic()` at the loop level and exit explicitly, or wrap the work in `asyncio.wait_for()`.